A solutions engineer is sketching an agent on a whiteboard and gets stuck on one arrow: how does the model, once it has a plan, actually get to the company's tables? Block's answer, described in Anthropic's case study, is a loop. Bradley Axen, Block's Principal Data and Machine Learning Engineer, called it "a complete workflow loop" and laid it out: "We run the LLM through a Databricks endpoint, connect it to our agent system goose, and then goose can call back to Databricks to access our databases and datasets." Goose, or codename goose, is Block's open source AI agent, with Claude as its default model. Databricks appears twice in the loop: first as the endpoint serving the model, then as the place goose returns to for Block's databases and datasets.